**How long a Claude Code mod's cached prompt lasts**

Five minutes after it was last used, a prompt cache entry written by a Claude Code mod's `$.model.complete` call expires. The call doesn't decide that lifetime, known as the TTL, because Claude Code takes it from the user's settings. A user who wants entries to last one hour makes the change there, by giving the setting `subagentPromptCacheTtl` the value `1h`.